The `tool_references` array inside a `tool_search_tool_search_result` object lists the tools that the Claude API's tool search tool found in the developer's catalog. When Claude's search matches no tool at all, that array simply comes back empty. The API treats this outcome as an ordinary result and does not report an error.

```json
{
  "type": "tool_search_tool_search_result",
  "tool_references": []
}
```